**Adding a group to a Claude Enterprise tenant by API**

An administrator of a Claude Enterprise organization who wants to create an RBAC Group programmatically sends an HTTP `POST` to the path `/v1/organizations/rbac_groups` on the Claude API. That call, named Create RBAC Group, places the new group in the organization's Claude Enterprise tenant. Access is limited by organization type: only Claude Enterprise organizations have the RBAC Groups API.